**Code review: data files for the `support` and `ops` categories in the Agent SDK workshop's freeform breakout**

A teammate submitted four JSON files for the freeform breakout of Anthropic's Agent SDK workshop. This review compares them with the shapes that the `support` and `ops` tool categories expect.

`customers.json` (`support`):

```json
[{"id": "101", "email": "ana@example.com", "name": "Ana", "plan": "basic", "status": "active"}]
```

Two changes are needed. Customer IDs use the `C-` prefix, so `101` should become `C-101`. The expected record also has a `notes` field alongside `id`, `email`, `name`, `plan` and `status`.

`tickets.json` (`support`):

```json
[{"id": "T-1", "customer_id": "C-101", "subject": "Login fails", "status": "open", "priority": "high", "thread": ["I cannot log in"]}]
```

The `T-` prefix and the top-level fields are right. The `thread` is not, because its entries are message objects rather than strings. Write each as `{"from": "...", "at": "...", "body": "..."}`.

`services.json` (`ops`):

```json
[{"name": "auth", "status": "offline", "dependencies": [], "current_alerts": [], "last_deploy": "..."}]
```

All five fields are present, but `offline` is outside the expected set. A service's `status` is `healthy`, `degraded` or `down`, and `down` fits here.

`alerts.json` (`ops`):

```json
[{"fired_at": "...", "service": "auth", "severity": "high", "message": "Logins failing"}]
```

The fields `fired_at`, `service`, `severity` and `message` match. The value `high` does not, since `severity` is `info`, `warning` or `critical`. For failing logins, `critical` is the suggested replacement.